**Q: Cowork can't pop open a browser, so how do I see skill-creator's review page, and how does my feedback get back to Claude?**

You get a standalone HTML file and a link to it. Cowork has no browser or display, so the skill-creator skill (anthropics/claude-plugins-official) tells Claude to generate the eval viewer, the page that shows test results for review, with this option:

```
--static <output_path>
```

The option writes an HTML file instead of starting a server, and Claude offers a link that you click to open it in your browser.

Feedback travels as a file too. With no server running, the viewer's "Submit All Reviews" button downloads `feedback.json`. Claude then reads the feedback from there, and it may have to request access first.